A developer at a solar installer runs a publicly reachable service that approves staff prompts to Claude. He wants proof that incoming requests are authentic and had planned to invent his own token scheme.

Inference hooks, the Claude Enterprise feature that calls this AI security server for allow or deny verdicts, already sign their requests. Saving the endpoint for the first time creates a webhook signing secret, and the server uses it to verify the signature on every request that arrives. The connection test is signed too, so the server needs the secret for that step.

The secret appears a single time. Whoever performs the setup should copy it into secure storage before clicking **Next** in the dialog box. If it gets lost, there is no way to view it again, and the only remedy is to rotate it.